**`projectConfigRoot` (TypeScript Agent SDK)**

`projectConfigRoot` is a TypeScript Agent SDK `query()` option, requiring Claude Code v2.1.275 or later, that holds the absolute path of the trusted checkout that `cwd` is a worktree of. Claude Code sets `CLAUDE_PROJECT_DIR` to this path. From it, rather than from `cwd`, Claude Code reads project settings, `.mcp.json`, and the project's `.claude/` commands, agents, skills, workflows, routines, and output styles. `CLAUDE.md` files and `.claude/rules/` are exceptions and keep loading from `cwd`.

```typescript
const options = {
  cwd: "/path/to/worktree",
  projectConfigRoot: "/path/to/project",
};
```